**Q: Some results in my Claude message batch came back `errored` with `invalid_request_error` while the rest went through. The failed ones were all flagged for the customer to pay. Related?**

Yes, that pattern is expected. Message Batches can't bill a customer through Linked billing, the beta Claude Platform OAuth feature that lets a customer's Claude organization pay for usage in your product. The refusal happens per request: each one marked for the customer gets an `errored` result with an `invalid_request_error`, and the batch's other requests run as usual. The batch as a whole doesn't fail.

Nobody is billed for the refused requests. To get their output from a batch, send them as requests that your organization pays for, with `bill_to` set to `self` or with no `billing_policy` field.